Does a prompt that was long enough to cache on Claude Opus 5 stay long enough after an upgrade? On Claude Fable 5.2 it does, because the 512-token caching minimum is unchanged. Requests planned around 128k max output tokens or a 1M token context also fit. An application that sends system messages partway through a conversation can continue doing so. The upgrade brings no relief on prefill or sampling parameters, however: whatever Claude Opus 5 restricts there is restricted on `claude-fable-5-2` as well.